**Review of a draft use-case write-up for the MCP Scientific Computing Interest Group**

The draft describes a climate analysis tool on a Model Context Protocol (MCP) server. These comments compare it with the scope of the Scientific Computing Interest Group, the MCP community group for scientific and engineering workflows.

**Comment 1: bare numbers.** The tool returns values with no units or uncertainty. Call this out as a gap. The group covers representing physical quantities with units of measure, dimensional information, quantity kinds, and uncertainty in both tool inputs and outputs, so that agents and clients can set guardrails that enforce physical constraints.

**Comment 2: unit mismatch.** The draft says client and server disagree on units and presents interceptors as the answer. Soften that wording. Interceptors are a potential implementation path for validating correctness and normalizing units between clients and servers, which is why the Interceptors Working Group is listed as related.

**Comment 3: oversized output.** The returned table does not fit in a model's context. Expand this part, because conveying arrays, tensors, tabular data and very large datasets is in scope, along with how such payloads are referenced and passed to tools.

**Comment 4: nothing recorded about the run.** Add what a second person would need to get the same result. Reproducibility and provenance work concerns capturing parameters, software and solver versions, and other inputs behind results obtained through MCP.

**Comment 5: domain framing.** Earth and climate science is one of the fields the group draws on, together with physics, chemistry, biology, astronomy and engineering. Mark which needs might apply outside climate work, since the group looks for requirements that recur across domains.